`CLAUDE_CODE_MODEL_CATALOG=off` turns off a behavior introduced in Claude Code 2.1.311. In that release, Claude Code running on Bedrock, Mantle, Vertex and Foundry was changed to load its model settings from a signed file hosted on downloads.claude.ai. Setting the variable to `off` stops Claude Code from loading model settings that way.

```
CLAUDE_CODE_MODEL_CATALOG=off
```